A head of sales at a business software firm is frustrated that every deal drags on and ends in bespoke setup work. He asks how a similar company found a way to reach the people who do the daily work.

Parcha, which sells AI compliance software to banks and fintechs, faced that pattern. Anthropic's case study says Parcha's enterprise solution required lengthy sales cycles, deep integrations and custom implementations for each institution.

The idea for a different route came from inside the company. When Parcha's team started using the Claude Agent SDK for its own engineering workflows, it realized that this agentic framework could power customer-facing compliance workflows that reach analysts directly. Parcha then used the Agent SDK to develop a fully agentic open-source intelligence research product, a tool that researches businesses and individuals from publicly available material, in two weeks.